A treasurer is asked how much debt her company would be looking at if it bought a supplier, and she wants a short answer she can find quickly. The Corporate Development (Corp Dev) tear sheet in S&P Global's plugin puts a compact Capital Structure sub-table below the financial summary, with four rows: Total Debt, Cash & Equivalents, Net Debt, and Net Debt / EBITDA. The figures come from balance sheet data already retrieved. Under the table, one sentence interprets leverage for an acquisition. The reference's example reads: "Net debt of $X represents Y.Yx EBITDA leverage, which is manageable for an investment-grade acquirer but would compound leverage in an LBO scenario." An LBO is a leveraged buyout.